A developer who needs Swift examples for adding Zoom Contact Center chat, video or a scheduled callback to an iOS app can find one short pattern for each channel in a single file. Two more patterns accompany them: one sets up the SDK context, and one handles rejoining a video session from an opened URL. Each channel is chosen through an item type, for example:

```swift
let item = ZoomCCItem()
item.sdkType = .chat
```

These five patterns make up "iOS Service Patterns", kept under the contact-center skill of the partner-built Zoom plugin in the anthropics/knowledge-work-plugins GitHub repository.